**How does the agent learn what a memory store is for? Can I give it directions specific to one Managed Agents session?**

You can, through the memory store resource's `instructions` field. It holds guidance on how the agent should use the store, applies per attachment, and accepts up to 4096 characters. That text is rendered into the memory section of the agent's system prompt.

The store's `description` reaches the agent as well, since it is also rendered into the system prompt. It is captured when the store is attached, and it comes back as an empty string if the store has no description. Both fields appear on the `memory_store` entry in the `resources` array of the session object that the beta Create Session endpoint (`POST /v1/sessions`) returns.